Between the question and the answer, a block of command output clutters the screen whenever a school cafeteria's developer shows off a menu-planning agent. She wants viewers to see only what the agent writes, and she wants the request to be easy to edit.

With the `ant` CLI, the first message of a Claude Managed Agents (beta) session, the kickoff, can be passed as YAML on stdin through a heredoc. The `> /dev/null` redirect discards the send command's own output:

```sh
ant beta:sessions:events send --session-id "$SID" > /dev/null <<'YAML'
events:
  - type: user.message
    content:
      - type: text
        text: Plan lunches for next week
YAML
```

The body is an `events:` list. Its entry has `type: user.message` and a `content` list whose item carries `type: text` and the `text` value. The reply is read from `ant beta:sessions:events stream`, which must be open before this command runs.